# Design note: what changes once the first sensitivity label is blocked

Sensitivity label blocking, an Enterprise plan setting, names Microsoft Purview labels that Claude for Excel, PowerPoint, Word, and Outlook do not work with. Several effects begin as soon as the list holds one label, and some of them reach content that has no blocked label at all.

**Attachments in Excel, PowerPoint, and Word.** Files in Office 97-2003 formats can no longer be attached, and neither can encrypted files.

**Encrypted documents on the web.** Office for the web does not let Claude read the label of an encrypted document, so such documents are blocked in Word and Excel for the web. Members should open them in the desktop app.

**Forwarding and attachments in Outlook.** Claude cannot forward an email with any attachment, and inline images count. It also does not read an attached PDF or current-format Office file whose label is blocked or unreadable.

**Lists and searches in Outlook.** Blocked email is omitted, as is email whose label cannot be read. Whole-mailbox searches skip Deleted Items and Junk Email, and Claude may be unable to list subfolders.

**Mailboxes and clients.** Email in shared or delegated mailboxes, which Claude for Outlook does not support, shows "Can't check this email's label". Some older Outlook versions show that text on every draft, and the remedy is an Outlook update or Outlook on the web.

**Timing.** Panes do not pick up the setting instantly. An add-in left open from before the first label was blocked checks nothing until the member reopens it. Subsequent list changes call for a 15-minute wait, a reload of the add-in, and reopening any document that is open.